A developer who chats with Claude and also wants to call the Claude API needs two separate arrangements. API usage is paid for on its own after setting up access to the Claude Console. The enhanced chat features come from the Claude Pro plan, a subscription that leaves Console API usage out.